# Questions developers ask about Claude Code channels

**What is a channel?**
It is an MCP server, installed as a plugin, that pushes events such as chat messages, webhooks and CI results into a running Claude Code session. The feature is in research preview.

**Does each event start a new cloud session?**
No. Other integrations spawn a fresh cloud session or wait to be polled. With a channel, the event shows up in the session you already have open.

**What if I close the session?**
Events arrive only while it is open. For always-on use, keep Claude running in a persistent terminal or a background process.

**Can I try one without connecting Telegram, Discord or iMessage?**
Yes. The fakechat quickstart gives a hands-on demo of the plugin flow before you connect a real platform.

**My company reaches Claude through Amazon Bedrock. Can I use channels?**
No. Channels aren't available there, nor on Google Cloud's Agent Platform or Microsoft Foundry. They require Anthropic authentication, either claude.ai or a Console API key.

**I'm on a Team plan. Is anything else needed?**
Team and Enterprise organizations must explicitly enable channels. Every user also needs to keep feature-flag fetching on.

**How do I make my Discord bot accept direct messages only from me?**
With Claude Code running under `--channels plugin:discord@claude-plugins-official`, DM the bot to get a pairing code. Then enter these at the Claude Code prompt:

```
/discord:access pair <code>
/discord:access policy allowlist
```

The `allowlist` policy is what restricts direct messages to your account.